**Byte-stable transcript storage in Postgres**

A project that needs byte-stable storage of transcript entries has two suitable Postgres column types: `json`, which keeps the text unchanged, and `text`. The type to move away from is `jsonb`, since it rearranges object keys on read-back. In the Claude Agent SDK for Python, the place to make this switch is the `entry` column used by `PostgresSessionStore`, the unpackaged example implementation of the `SessionStore` protocol that is copied into a project and uses `jsonb` as written.